**Questions and answers: negative controls in the Binder Gauntlet back-test**

*Which proteins served as negatives?*
The back-test for Binder Gauntlet, a skill in Anthropic's anthropics/life-sciences repository, scored eleven presumed non-binders against PD-L1, matched in format to the known binders. Seven bind unrelated targets: a caplacizumab single domain, brolucizumab single-chain Fv, an anti-EGFR adnectin, the anti-HER2 DARPin H10-2-G, the anti-HER2 affibody ZHER2:342, an anti-CTLA-4 anticalin and the de novo interleukin-2 mimetic Neoleukin-2/15. Four are folded proteins with no binding role: Top7, α3D, the protein G B1 domain and ubiquitin.

*Why "presumed"?*
To the authors' knowledge, none of the eleven has been assayed against PD-L1. The back-test did not assay them either: `backtests.md` holds only computed values for public reference proteins and contains no binding, expression, stability or safety measurement. It also shows no session designs, whose results live in `example-run/` and `evals/`.

*How did they score?*
All were low on "all three", the mean ipSAE interface confidence across fast ESMFold2, full ESMFold2 and Protenix. Top7 led at 0.24, followed by the adnectin at 0.22, the DARPin at 0.16 and brolucizumab at 0.15. Nothing else exceeded 0.06. Protenix taken alone was higher, giving Top7 0.44, brolucizumab 0.42 and the adnectin 0.33.

*What were they compared with?*
Four anchors from `rubric.md` Part 3 were measured again in the same batch. Natural PD-1 ectodomain (PDB 4ZQK, chain B) scored 0.83 and engineered high-affinity PD-1 (PDB 5IUS, chain A) 0.84, while shuffled natural PD-1 scored 0.00 and barstar (PDB 1BRS, chain D) 0.03. Every anchor entry came within 0.02 of the Part 3 table measured the day before, so the two batches share one ruler.